**The `fhir-developer` skill**

`fhir-developer` is a skill in the Claude for Healthcare plugin that covers FHIR API development, FHIR being a standard for exchanging healthcare data. Anthropic's README gives its audience as general rather than payer, provider or pharma. Three topics are listed for it: R4 resources, SMART authorization and endpoint patterns. It is separate from the plugin's `fhir` skill, which connects to an EHR and pulls a patient's chart and notes.